# Worked Example: Resuming an Interrupted Full Protocol Run

Suppose a protocol writer runs the clinical-trial-protocol skill from the anthropics/healthcare GitHub repository in Full Protocol mode, which goes through Steps 0-5 sequentially. Steps 0 and 1 finish, and Step 2 then fails.

**At the failure.** The skill tells Claude to ask whether to retry or exit, and to save the current state so the workflow can be resumed. The writer exits.

**Between sessions.** The skill lists Python dependencies as required for Step 2, so the writer confirms that they are installed:

```bash
pip install -r requirements.txt
```

This covers scipy >= 1.11.0 for statistical calculations and numpy >= 1.24.0 for numerical operations, which together support accurate sample size calculations for clinical protocols.

**On restart.** Because `waypoints/intervention_metadata.json` exists, the welcome message includes this block, with the placeholders filled in:

```
✓ Found existing protocol in progress: [Intervention Name]
  Type: [Device/Drug]
  Completed: [List of completed steps]
  Next: [Next step to execute]
```

Here the completed list would show Steps 0 and 1, and the next step would be Step 2. The skill is designed to carry on from the last completed step.

**Continuing.** Each step's instructions live in a markdown file called a subskill, and Claude is told to load them on demand. It reads `references/02-protocol-foundation.md` only when Step 2 is ready to execute, follows all of the instructions in it, and handles the later steps in the same way.

**Finishing.** After Step 4, the skill pauses so the writer can review the draft protocol. The final protocol document is generated when the writer is ready.